**`mcp_oauth` compared with `static_bearer`**

`mcp_oauth` differs from `static_bearer`, the other MCP (Model Context Protocol) credential type in a Claude Managed Agents vault, in token renewal. Tokens stored as `mcp_oauth` are refreshed automatically through the standard OAuth 2.0 `refresh_token` grant. In other respects the two work alike: both are keyed by `mcp_server_url`, and both have their token injected when the agent connects to the server at that URL.